**Q: Offline access on a Linked billing app: should everyone just enable it?**

No. The way your back end bills decides it. **Offline access** is the setting in the Linked billing beta on Claude Platform that lets your OAuth app ask for refresh tokens.

Leave it off when all billing goes through the operator service account's own credential.

Turn it on when you bill with customers' own access tokens. Two situations call for that approach. In the first, code that you don't fully control calls Claude for a customer, as an agent in a sandbox does; a customer's token can bill only that customer. In the second, you want every billed request to use the customer's own access token.